The Playground in the Claude Console falls outside Access Transparency, so human access by Anthropic personnel to prompts run there generates no `anthropic_access` events on the Compliance API Activity Feed. Claude for Enterprise (claude.ai seats) and Claude for Work are likewise not covered. Claude Free, Pro, Max and Ultra are consumer plans, and consumer plans are not eligible for the feature.